**Our template stamps `clientAuth` only. Problem for a tunnel server cert?**

*The profile we reuse sets `ExtendedKeyUsage` without `serverAuth`. Also unsure which hostname to request.*

Yes, that profile breaks the rule. On an MCP tunnel server certificate (Claude Platform, research preview), the `ExtendedKeyUsage` extension is optional, but once it is present it must include `serverAuth`. Either add `serverAuth` or issue the certificate without the extension.

For the hostname, the Subject Alternative Name must include a DNS name matching `<route>.<tunnel-domain>`, where the tunnel domain is the base domain assigned to your tunnel. A route named `wiki` needs `wiki.<tunnel-domain>`. The wildcard `*.<tunnel-domain>` covers all routes with one name. These checks matter only for certificates issued by your own PKI, since the setup component's output already complies.